**Q: Do MCP extension versions track the protocol version?**

No. SEP-2133 (created 2025-01-21) versions Model Context Protocol extensions separately from the core protocol. It gives two reasons. Extensions are optional additions to the specification, so nothing requires their versions to be tied to the core's. Separate versions also allow more rapid iteration on an extension. The SEP says that extensions SHOULD be versioned, but it leaves the exact versioning approach unspecified.

One caveat applies to anything read from SEP-2133: it is a Final proposal kept as a historical record, and the current MCP specification with its changelog holds the authoritative requirements.